**Parsing Plugin installation settings here. How can I tell whether one applies to everybody or to a single group?**

Read `target.type` on the setting. In the Plugins API for Claude Enterprise organizations, the `target` of a Plugin installation setting takes one of two shapes. `{"type": "organization"}` means every member of the organization, and it marks the Plugin's own organization-wide setting. An object with `type: "rbac_group"` marks one RBAC Group's own setting and carries `rbac_group_id`, the ID of that RBAC Group. Only the group shape has `rbac_group_id`, so check the type before reading that field. These objects arrive in the `data` array of `GET /v1/organizations/plugins/{plugin_id}/installation_settings`.